**Causes and fix for `resumption_request_changed`**

`resumption_request_changed` reports a mismatch between a request and what its resumption token allows. The difference can be in a field, a beta header, the user profile or a block, and even a change in key order can count. A `max_tokens` value that is too low triggers it as well. The code appears in `error.details.error_code` of a 400 `invalid_request_error` from Resumable Messages, a Claude Platform beta. Correct the request, then send it with the same token.